A finance team preparing for a leadership review may need a refreshed four-quarter forecast, three comparable cases and a short explanation that executives can read quickly. Claude can produce all of this in one task: it updates the financial driver model with the newest actuals, projects four more quarters, builds base, upside and downside versions, records every changed assumption, and drafts a single-page plain-English memo. Claude Academy publishes this workflow as its forecast scenarios use case.